**Tax traffic is extremely spiky. Did Claude hold up at TurboTax's peak volume?**

According to Anthropic's case study on Intuit, it did: Claude scaled to serve millions of TurboTax customers during peak tax season. That capacity was a necessity, because the days when people file their taxes are concentrated in a small span. Anthropic also says Intuit could depend on Claude's safety, security and reliability to deliver optimal performance to its end customers. Intuit accessed Claude via Amazon Bedrock for Intuit Assist for TurboTax, its AI financial assistant.